**Q: Too much noise in the Claude Code panel. Way to collapse tool output in VS Code?**

Turn on `claudeCode.focusView`. This Claude Code VS Code extension setting tucks tool calls, tool results, and thinking behind expandable rows, so you can open a row when you want the detail. It defaults to `false` and requires extension v2.1.221 or later.

One item is treated differently on newer builds: on v2.1.225 or later, Claude's latest to-do list stays visible while the setting is on. To enable it, open VS Code's settings and search for the full name `claudeCode.focusView`.